Mei leads the volunteer team behind a community theater's posters, programs and social posts. Their Canva files are scattered, and she wants to group everything by production and leave a note on the draft poster asking for a larger date. She would like to do both from Claude.

The Canva connector for Claude has tools for each job. Three deal with folders: `create-folder`, `move-item-to-folder` and `list-folder-items`. As their names indicate, these correspond to making a folder for the spring play, moving the related items into it and listing what the folder holds. One further tool handles feedback: `add-comment-thread-to-design`, which fits her note on the poster. All four appear in the tool list on the connector's page in the Claude marketplace, and Mei adds the connector through the "Add to Claude" link there.